**Which editors does Claude Code integrate with? I use a JetBrains IDE and my coworker uses Cursor.**

Both of you are covered, though by different kinds of integration. Anthropic's product page lists a native extension for VS Code, with Cursor and Devin Desktop named alongside it, so your coworker would use that extension. For JetBrains IDEs, Claude Code offers a terminal plugin, which is the option for you. There is also the terminal itself: Anthropic says that Claude Code, its coding product, works there with all your CLI (command line interface) tools alongside popular IDEs.